Two identifiers come back for the same Slack channel, and a developer at a landscaping company suspects duplicate records in the crew-scheduling tool he is connecting to Claude's Slack setup. One value begins with `slch_`, the other with `C`.

Nothing is duplicated. The Claude Tag API (in beta, for Claude Enterprise organizations only) manages Claude Tag in Slack and knows each channel by two IDs:

| Issued by | Starts with | Where it appears |
| --- | --- | --- |
| The Claude Tag API | `slch_` | `id` on the channel, and `slack_channel_id` in request bodies and responses |
| Slack | `C` or `G` | `slack.channel_id`, and the `slack_channel_id` query parameter |

His table needs a column for each. The `slch_` value goes into request bodies as `slack_channel_id`, while the `C` or `G` value belongs in the query parameter of that name.